Treating Claude's proposals like a colleague's suggestions gives a scientist a way to respond to them: name the points worth challenging, name the appealing ones, send both to Claude, and read its reply. This feedback round follows Claude's more ambitious versions of an experiment and forms the closing step of "Think more ambitiously," an exercise in the Claude Academy beta course AI Fluency for Scientists.